**Q: Does Claude's komoot connector find places to stop too, like cafés or huts, or only the routes?**

It finds places as well. Alongside routes, the komoot connector lets Claude look up highlights, the term used for individual points of interest outdoors. The examples given in the Claude marketplace listing are viewpoints, summits, waterfalls, cafés and mountain huts, so both of the stops you mention are covered. Those five are offered as examples, and they range from natural features such as waterfalls and summits to places like cafés and huts. Highlights have their own tool in the connector, `find_highlights_by_location`, which is separate from the tool that finds hiking, cycling, running and mountain biking routes.